A build engineer committed a project setting that points the Claude Code sandbox at a custom ripgrep binary stored in the repository. After the team updates, the setting has no effect.

This was a deliberate change. Claude Code 2.1.232 (August 13, 2026) made `sandbox.ripgrep`, the setting that overrides the sandbox's ripgrep binary, honored only from user settings, managed settings and settings passed with `--settings`. Project settings can no longer override it, so he has to move the value to one of those three places.

If an administrator delivers it as a server-managed setting, an approval step follows. In the same release, the managed settings approval dialog began requiring approval for server-managed sandbox binary overrides: `sandbox.bwrapPath`, `sandbox.socatPath` and `sandbox.ripgrep`.